**The Desert Rose theme in Anthropic's theme-factory skill**

Anthropic's GitHub repository anthropics/skills holds skills for Claude. A skill is a folder of instructions, scripts and resources that Claude loads dynamically to improve its performance on specialized tasks. One of these skills is theme-factory, and among its files is a short definition of a theme named Desert Rose, stored at `skills/theme-factory/themes/desert-rose.md`.

The file opens with a one-line description: "A soft and sophisticated theme with dusty, muted tones perfect for elegant presentations." Below that description it specifies a color palette and a typography pairing.

Four colors make up the palette, and each is given a name and a hexadecimal color code:

- Dusty Rose, `#d4a5a5`
- Clay, `#b87d6d`
- Sand, `#e8d5c4`
- Deep Burgundy, `#5d2e46`

For type, Desert Rose stays within one font family and separates the two levels of text by weight. Headers are set in FreeSans Bold, and body text is set in FreeSans. The file records this in two lines under its Typography heading:

```markdown
## Typography

- **Headers**: FreeSans Bold
- **Body Text**: FreeSans
```

A presentation styled with Desert Rose therefore draws on four named colors and two font settings, bold FreeSans for headings and plain FreeSans for running text, all in service of the soft, muted look that the theme's description states.